Freelance developer Amara has two clients this quarter. One keeps its code on the public hosted service at GitLab.com, while the other, a university lab, runs GitLab on its own servers. She would like to use Claude Code with either client's projects and wonders whether the lab's setup rules that out.

It does not. The GitLab plugin for Claude Code works with both GitLab.com and self-managed GitLab instances, meaning installations that an organization runs itself. The plugin connects Claude Code directly to the user's GitLab instance, so either kind of hosting is supported. Once the plugin is installed and authenticated with her GitLab account, Amara can try a prompt such as "show me open merge requests in my project" from within Claude Code.